**`max_tokens` versus `model_context_window_exceeded`**

`max_tokens` and `model_context_window_exceeded` are two separate `stop_reason` values in the beta Claude Messages API, and they refer to different limits. `stop_reason: "max_tokens"` means the response reached either the `max_tokens` limit set in the request or the model's maximum. `stop_reason: "model_context_window_exceeded"` means the model reached the limit of its context window. The request parameter `max_tokens` is the maximum number of tokens to generate before stopping.